Sometimes a client needs details about a Claude Enterprise item without pulling its content. The Compliance API offers a metadata-only call for each kind of item, next to the call that returns the content. After noting where the ID was found, use Get file metadata (partner of Download file content), Get generated-file metadata (partner of Download a Claude-generated file), Get artifact metadata (partner of Download artifact content), or Get project document metadata (partner of Get project document content).